**Q: I step away from Claude Code, come back, and have completely lost the thread of what we were doing. Is there something that catches me up?**

There is a recap feature for this. Claude Code 2.1.108 (April 14, 2026) added it to provide context when you return to a session. You configure it in `/config`, and you can ask for one manually by typing `/recap`.

Telemetry settings mattered in that first version: if telemetry was disabled, you could force the recap on with the `CLAUDE_CODE_ENABLE_AWAY_SUMMARY` environment variable. Claude Code 2.1.110 (April 15, 2026) then enabled session recap for users with telemetry disabled (Bedrock, Vertex, Foundry, `DISABLE_TELEMETRY`), with an opt-out through `/config` or `CLAUDE_CODE_ENABLE_AWAY_SUMMARY=0`.